For a home-brewing recipe assistant, a Go developer writes one generic `Retire()` helper. It tries removal first and falls back to shelving. The helper compiles for most resource types, then fails when he reaches the revision history of the assistant's saved notes.

Those revisions are Memory Versions in Claude Managed Agents (beta), and they have neither `delete` nor `archive`. The operation offered in their place is `redact`. The complete set of Go methods is:

```
client.Beta.MemoryStores.MemoryVersions.List
client.Beta.MemoryStores.MemoryVersions.Get
client.Beta.MemoryStores.MemoryVersions.Redact
```

Python and TypeScript name them `list`, `retrieve` and `redact` under `client.beta.memory_stores.memory_versions`. His helper needs a separate branch for this type. The neighbouring types differ too: Memories can only be deleted, while Memory Stores can be deleted or archived. Memory store endpoints use the beta header `agent-memory-2026-07-22`, which the SDK sets.